# How to Narrow a Query in the Enterprise-Search `search` Skill

The `search` skill in Anthropic's enterprise-search plugin (repository anthropics/knowledge-work-plugins) has Claude search several connected tools from one question. Knowing what Claude is told to read from that question helps in phrasing it.

**Supply the signals the skill parses.** Claude is directed to look for five things: intent (a decision, a document, a person, a status update or a conversation); entities (people, projects, teams, tools); time constraints such as "this week", "last month" or a specific date; source hints such as "that email" or "the doc"; and explicit filters.

**Add a filter for a hard limit.** Five are available:

- `from:` restricts by sender or author.
- `in:` restricts by channel, folder or location.
- `after:` keeps only results after a date.
- `before:` keeps only results before a date.
- `type:` restricts by content type: message, email, doc, thread or file.

**Expect a translation for each tool.** The skill has Claude write a sub-query, a targeted search in one tool's native syntax, for every available source. In chat, `from:` becomes the sender, `in:` becomes the channel or room, and dates become time-range filters. Email handles `from:` and dates the same way, and turns `type:` into attachment filters or subject-line searches as appropriate.

**Know how the other tools are queried.** Cloud storage sub-queries use file query syntax (name contains, full text contains, modified date, file type) and consider both a file's name and its content. Project tracker sub-queries map to task text search plus assignee, date and project filters. CRM sub-queries run across Account, Contact, Opportunity and other relevant objects.